Width and height of 20, a view box of `0 0 24 24`, `aria-hidden="true"`, and one path filled `#D97757` describe the graphic that precedes the words "Sign in with Claude" or "Link your Claude organization". It is written directly inside the anchor (path data abbreviated):

```html
<a class="claude-button" href="/claude/billing/link">
  <svg xmlns="http://www.w3.org/2000/svg" viewBox="0 0 24 24" width="20" height="20" aria-hidden="true">
    <path fill="#D97757" d="..."/>
  </svg>
  Link your Claude organization
</a>
```

The graphic is the Claude logo, used in both Claude button samples of the Claude Platform OAuth beta.